**Q: We use a mix of Haiku 4.5, Sonnet 5.5 and Opus 4.7. Is global routing on Amazon Bedrock limited to the newest generation?**

It isn't, and all three of yours qualify. The global endpoint of Claude in Amazon Bedrock routes dynamically across all available regions with no pricing premium, and it is available for these models:

- Claude Fable 5.1 and Claude Fable 5
- Claude Opus 5.5, Claude Opus 5, Claude Opus 4.8, and Claude Opus 4.7
- Claude Sonnet 5.5 and Claude Sonnet 5
- Claude Haiku 5.5 and Claude Haiku 4.5

Model access is a separate check, since Amazon Bedrock sets criteria per model. Claude Haiku 4.5 and Claude Opus 4.7 are open to all Bedrock customers; for Claude Sonnet 5.5, check model access in the AWS console.